**Q: When is MCP the right thing to reach for with Claude?**

Anthropic's guide "Skills explained" (March 5, 2026) recommends the Model Context Protocol (MCP), an open standard for connecting AI assistants to external systems, in four situations. The first is accessing external data, with Google Drive, Slack, GitHub and databases as examples. The second is using business tools, such as CRM systems and project management platforms. The third is connecting to development environments, which covers local files, IDEs and version control. The fourth is integrating with custom systems, meaning your own proprietary tools and data sources. In each case Claude needs to reach a system where data or tools already live.